An infrastructure engineer had told Claude Code which Google Cloud region to use for Opus 5.5 on Google Cloud's Agent Platform. After an update, a neighboring team got the newer Opus while his sessions stayed on the old one, and he suspected a failed install.

The region explained it. Claude Code 2.1.354 (December 21, 2026) changed Opus 5.6 and Sonnet 5.6 on Agent Platform to use the region already set for the 5.5 models. If that region lacks the 5.6 models, Claude Code stays on 5.5.

He can override the inherited region with one environment variable per model:

- `VERTEX_REGION_CLAUDE_5_6_OPUS` for Opus 5.6
- `VERTEX_REGION_CLAUDE_5_6_SONNET` for Sonnet 5.6

Setting the Opus variable to a region that offers Opus 5.6 means the region set for 5.5 no longer decides where the new model runs.